**I hit Refresh on our linked cloud account and it still didn't link our Claude Platform organization. Is there one standard fix?**

No single fix covers it. In Anthropic's Verification Portal, clicking **Refresh** on a linked cloud account can finish without linking a Claude Platform organization, and the next step depends on the message that the portal displays:

- “No Claude Platform organization was found for this account”: if you created the organization recently, click **Refresh** again in a few minutes.
- “The Claude Platform organization on this account is already managed under another Verification Portal profile”: sign in as an admin of that organization, or contact Anthropic support.

Read the wording before you act, because the first case calls for a later retry and the second calls for an admin sign-in or support.